**`@path` on plain scalar flags of the `ant` CLI**

`@path`, the notation that Anthropic's `ant` CLI uses to inline a file, is not reliable on plain scalar flags. Some of them send the value exactly as typed, including `--system` on `beta:agents` and `--content` on `beta:memory-stores:memories` (both part of the beta Managed Agents API). For those fields, put the reference in a body on stdin, where it is expanded:

```sh
ant beta:agents create --name "Researcher" --model '{id: claude-sonnet-5-6}' <<'YAML'
system: "@./prompts/researcher.txt"
YAML
```